A logistics developer logs what his agent gets back from two external tool servers. One server's results print as readable text, the other's print as `[object Object]`, and occasionally the logger throws on a missing value.

In the TypeScript Claude Agent SDK, tools from MCP (Model Context Protocol) servers have dynamic names of the form `mcp__<server>__<tool>`. Their results have the type `McpOutput`, and the server determines whether a result is a string or an array of content blocks.

```typescript
function logMcpResult(out: McpOutput | undefined) {
  if (out === undefined) return;
  if (typeof out === "string") console.log(out);
  else if (Array.isArray(out)) out.forEach((block) => console.log(block.type));
}
```

The exported type can mislead in two ways. Its trailing plain-object branch is only a schema-generation artifact. It also omits `undefined`, although the value may be `undefined` at runtime, so he adds that check himself.